# Questions about Claude Code's auto mode

Auto mode is a permission mode in which a classifier model, instead of you, reviews Claude's actions before they run.

**Why does my plan approval prompt lack "Yes, and use auto mode"?**
That option is renamed in two situations. It becomes **Yes, auto-accept edits** when the session can't use auto mode. It becomes **Yes, and switch to BYPASS PERMISSIONS (no further prompts) for this session** when you started the session with bypass permissions enabled.

**Claude Code says auto mode is unavailable. Should I keep retrying?**
Begin by checking the plan, organization, provider, and model requirements, and see whether a settings file sets `disableAutoMode`. The other possibilities are that Anthropic disabled auto mode server-side or that the server rejected it for your account. Either response leaves it off for the rest of that session, so try a fresh session later.

**Does "cannot determine the safety" mean the same thing?**
No. That message, which names a model, reports a failed classifier request. It is usually transient, but on Amazon Bedrock it can recur until your account can invoke that model.

**Why do I get fewer clarifying questions?**
Auto mode nudges Claude to keep working. Questions still come when your prompt or a skill explicitly relies on them. If you want more autonomy in a mode that keeps its prompts, choose the Proactive output style.

**What changes on February 16, 2027?**
From that date, actions that auto mode would check can produce a prompt or a denial unless you have updated to v2.1.345 or later and your sessions use server-side classifier review.